A product director at a logistics startup asks for a weekly digest of who was let into design projects and whether they can change anything. The internal tools engineer would rather not ask project owners to report this by hand.

The Compliance API has a matching event. The `design_project_member_added` activity (object `DesignProjectMemberAdded`) records that a member was granted access to a Claude Design project:

```http
GET /v1/compliance/activities?activity_types[]=design_project_member_added
```

Four fields describe the grant. `design_project_id` names the project, `principal_id` identifies the member, `principal_type` gives the kind of member, and `role` is "viewer", "commenter", or "editor". One rule simplifies the digest: members whose `principal_type` is "compartment", meaning a named access group, are always view-only. Commenter and editor grants therefore go to other kinds of member.